The spot-check of gating graders in `/claude-api hillclimb` covers the graders that an eval's gates depend on. A grader passes on two conditions. It reads the artifact that the Claude agent actually writes, and nothing outside the fixture can flip its verdict. Host repo state, pre-seeded files and the wall clock are examples of such outside influences. A grader that escapes its fixture is measuring the environment, and its result does not describe the agent.